Listing agent runs and cancelling an agent are the two operations named by a pair of agent tools available to Claude through one sales plugin. Two further tools, `answer_question` and `get_me`, appear in the same tool list.

```
cancel_agent
list_agent_runs

answer_question
get_me
```

The plugin that supplies all four is Unify, whose Claude marketplace listing describes it as finding, enriching and sequencing prospects from 40+ data sources.